**Three flags of `cma-server-admin bootstrap`**

`cma-server-admin bootstrap`, the admin CLI command that sets up an environment on a self-hosted Claude Managed Agents server, takes these flags:

* `-base-url`: the address at which workers reach the server.
* `-name`: the environment's name, such as `my-env`.
* `-key-file -`: used with the server API key piped into the command.

```bash
echo "$ANTHROPIC_API_KEY" | ./cma-server-admin bootstrap \
  -base-url http://127.0.0.1:8400 -name my-env -key-file -
```

In this command, `ANTHROPIC_API_KEY` holds the server API key, not a Claude API key. The admin CLI itself calls the `-base-url` address, so the machine where you type the command must be able to reach it.